Stock counts at a bowling alley's pro shop live in an aging desktop program, which an agent updates by clicking and typing. The developer's environment never implemented magnifying part of the screen, and she is moving the agent from Claude Haiku 4.5 to Claude Haiku 5.5.

Claude Haiku 5.5 supports computer use through a toolset, and declaring the old `computer_20250124` tool returns a 400 error. She drops the `computer-use-2025-01-24` beta header and replaces the `tools` entry with:

```json
{"type": "computer_toolset_20260801"}
```

Zoom is on by default in the toolset. Since her environment doesn't implement it, she adds:

```json
"configs": {"zoom": {"enabled": false}}
```

These edits aren't the whole job. The move also requires the other request and agent-loop changes that apply when migrating from `computer_20251124` to the toolset.